**Q: I leave Claude Code running overnight and come back to find it sitting at a permission prompt. Is there a way to make it carry on?**

Yes. Claude Code has a setting named `permissions.denyInsteadOfPrompting`. A permission prompt is the point where Claude Code stops and waits for you to approve a tool call. Set `permissions.denyInsteadOfPrompting` to true, and a tool call that would have waited for your approval is denied instead, and the turn continues. The call is refused, not approved, so the session goes on without that action. The result is that unattended sessions stop less often. One cost comes with it: the setting also takes away Claude's question and plan tools. It is available from Claude Code 2.1.319.